Capital letters in a UUID make an entry in a Claude for Government tenant allowlist invalid, whether the whole UUID is uppercase or only part of it. Dropping the `umb_` prefix, by contrast, is accepted. An entry can therefore be written in full, as below, or as the dashed lowercase UUID alone:

```text
Anthropic-Allowed-Tenant-Ids: umb_11111111-1111-4111-8111-111111111111
```

The value, `umb_` plus a lowercase UUID with dashes, is a tenant ID, and these rules govern how it appears in the `Anthropic-Allowed-Tenant-Ids` header for tenant restrictions.